Kwame, who sells framed wall art, plans to end his three-clip ad on a calm shot of the model standing relaxed, hands at her sides. He already has that picture and wants to build the last clip from it.

The QuickDesign skill's narrative-arc reference, in the anthropics/claude-plugins-community repository, rules this out. For the closer, the final segment, it says never to reuse a "final pose" reference image. It warns that such an image leaves Seedance nowhere to go and yields 11s of frozen output that looks dead.

Two things are always required instead. The first is an action-loaded reference showing the subject mid-gesture, such as pointing or reaching, generated via nano-banana-2 if needed. The second is motion-verb action lines, for example: "She lowers her hand from the wall, takes a small step back, and gives a soft shrug-smile".